A freelance translator cancels her subscription to a document service and closes her account. Tomás, who maintains the service's backend, is writing the cleanup job and needs to remove the record that the service registered for her with Anthropic.

That record is a user profile, which a platform creates through the beta User Profiles API to register an end customer so that requests can name who they are for. Delete User Profile removes it:

```
DELETE /v1/user_profiles/{user_profile_id}
```

An end customer closing their account is the example case that the API reference gives for this endpoint. Tomás has the cleanup job look up the translator's stored profile ID, substitute it for `{user_profile_id}`, and send the request. The path is the same one used to get or update a single profile, and the `DELETE` method selects the deletion.